Two colleagues at a law firm compare notes over lunch. A senior associate and a contract reviewer both plan to ask Claude about documents on the firm's eDiscovery platform, and the reviewer asks whether going through Claude will show him everything the associate can see.

With the Epiq Discover tools from the Claude marketplace, it will show him what his own permissions cover. The listing states the rule in one line: "Every call runs as the authenticated user; results are scoped to their permissions." The authenticated user is the person signed in. When the reviewer's request leads to a call such as `list_projects` or `browse_files`, that call runs as him and returns results within his permissions. The associate's calls run as her, within hers. If their permissions differ, the same request can come back with different results.